**Briefing: the Linear plugin for Claude Code**

The Linear plugin is an issue tracking integration listed in the Claude plugin marketplace at claude.com/marketplace/plugins/linear. Its job is to connect Claude Code to Linear, an issue tracking platform, so that the work a developer records in Linear can be handled from the same terminal in which Claude Code runs.

*What it connects to.* The marketplace listing calls Linear a modern issue tracker and describes its interface as fast, streamlined and designed for product teams. According to the listing, the plugin integrates seamlessly with that interface.

*What it covers.* Through the plugin, a user can create issues and manage them, manage projects, update statuses and run searches across Linear workspaces. The stated aim is to keep the software development workflow in sync, and to do so without the user leaving the terminal.

*Everyday tasks.* Four jobs are singled out as things to do directly from Claude Code:

- filing bugs,
- tracking feature requests,
- updating project statuses,
- querying the issue backlog.

The first two concern individual items of work that a team records in Linear, the third concerns projects, and the fourth reads back the issues already recorded.

*Adoption.* The install count shown on the plugin's marketplace listing was 48,038.